**Decision guide: choosing a Mastercard Developers tool for an integration task**

A developer working with an AI assistant on a Mastercard integration can use Mastercard Developers, a Claude marketplace plugin (claude.com/marketplace/plugins/mastercard-developers) that offers current Mastercard APIs, docs and guides. Its listing says agents can use it to discover Mastercard services, retrieve integration guides and produce accurate code without depending on stale training data. The questions below pair common needs with the plugin's nine tools, going by their names.

*Is the goal to find out which Mastercard services exist?* The tool named for this is `get-services-list`.

*Does the task call for reading documentation?* Three tools carry that name: `get-documentation`, `get-documentation-section-content` and `get-documentation-page`.

*Is the question about a specific API operation?* The candidates are `get-api-operation-list` and `get-api-operation-details`.

*Is the work about authentication?* The plugin supplies authentication guides for three schemes, each with its own tool:

1. For OAuth 1.0a, call `get-oauth10a-integration-guide`.
2. For OAuth 2.0, call `get-oauth20-integration-guide`.
3. For Open Finance, call `get-openfinance-integration-guide`.

As an example, suppose a developer asks the assistant to write code against a Mastercard API that uses OAuth 2.0. The assistant could retrieve the OAuth 2.0 guide with `get-oauth20-integration-guide` and consult `get-api-operation-details` for the operation in question, then write the code from what it retrieved instead of from memory.